The `procedure-coding` skill in Anthropic's anthropics/healthcare repository treats devices and implants used during a facility procedure as HCPCS Level II C-codes. For any catheterization, endoscopy, interventional or implant procedure, each single-use device consumed codes separately under hospital outpatient rules. Its examples are a guide wire, introducer or sheath, diagnostic or guiding catheter, lead, stent, closure or embolization device, and balloon. Claude is told to read both the operative or procedure narrative and the supply or implant log, since operative prose often names devices only in passing: "wire advanced," "sheath placed," "device deployed".